Every night, a bank's mainframe works through a queue of scheduled jobs that process the day's transactions in bulk. Ji-ho, the infrastructure engineer who looks after them, has been asked to propose a way to switch those jobs off for good and move the work to small pieces of code that run without a server his team manages.

One topic of the on-demand webinar "Transform Legacy Systems into Strategic Assets: Code Modernization with AI," from Anthropic and Deloitte, covers this move. Under the heading "Real-World Modernization Strategies," the webinar presents tested frameworks for decommissioning legacy mainframe batch jobs with serverless functions. Batch jobs are the scheduled bulk tasks Ji-ho maintains, decommissioning means retiring them, and serverless functions are the replacement he was asked to consider. He can watch that part of the webinar as input for his proposal.